An associate general counsel at a retailer has just approved a letter demanding payment from a landlord. The dispute might grow, and he would rather not retype the same details if it needs to be tracked alongside his other cases.

The last step of the demand-draft skill in the claude-for-legal litigation-legal plugin addresses this. Once the .docx draft and the post-send checklist are written, the skill assesses the demand's materiality by heuristic and offers to create a matter. The choice is his. If he says yes, it hands off to the `matter-intake` skill with pre-populated fields. The plugin's intake turns new matters into structured log entries and per-matter history files, which its status rollups and briefings draw on through the log.